A remote MCP app that authenticates with a static bearer token cannot be listed in the Claude connector directory, because such tokens are reserved for private deployments. To be eligible, the app needs OAuth (DCR or CIMD) or the authless setting `none`. This rule is one of the hard review criteria in the connector-directory submission checklist that comes with `build-mcp-app`, a skill in the `mcp-server-dev` plugin of anthropics/claude-plugins-official.